On Google Cloud, a developer who wants Claude's answers backed by exact document passages can use either the Google managed or the Anthropic managed variant of Claude Models on Google Cloud. Neither variant limits the capability to certain models: each supports it for all models by way of the Messages API. The capability is Claude's citations feature.